When the clinical-trial-protocol-skill from Anthropic's anthropics/life-sciences repository is invoked, its instructions tell Claude to show a welcome menu and then stop and wait for the user to pick 1, 2 or 3. Option 1 is Research Only, which runs Steps 0-1. Option 2 is Full Protocol, which runs Steps 0-5. Option 3 is Exit. The first two choices set the `execution_mode` value:

```
execution_mode = "research_only"
execution_mode = "full_protocol"
```

The first line follows from option 1 and the second from option 2.